Eight polished pages for a 10-point management plan and two thin pages for 30-point past performance is a bad split, because a solicitation's evaluation criteria publish how the points will be awarded. A writer who favors the interesting part over the valuable part loses by a gap that shifting the effort would have closed. Putting the pages where the weights are heaviest is the advice of grant-rfp-writer, the grant and RFP writing skill in Anthropic's small-business plugin.